Sofia is hand-writing a small Model Context Protocol (MCP) client for a library catalog. She wants live change alerts and first tried a request that contained only a method name.

A `SubscriptionsListenRequest`, defined in SEP-2575 ("Make MCP Stateless", Final, created 2025-06-18), needs more. Its method is `subscriptions/listen`, and its params hold `_meta` plus a required `notifications` object:

```ts
method: "subscriptions/listen";
params: {
  _meta: {
    "io.modelcontextprotocol/protocolVersion": string;
    "io.modelcontextprotocol/clientInfo": Implementation;
    "io.modelcontextprotocol/clientCapabilities": ClientCapabilities;
  };
  notifications: {
    toolsListChanged?: boolean;
    promptsListChanged?: boolean;
    resourcesListChanged?: boolean;
    resourceSubscriptions?: string[];
  };
};
```

The three `_meta` fields state the protocol version, identify the client software (`Implementation` requires `name` and `version`) and declare the client's capabilities for this request. In `notifications`, Sofia opts in to each type she wants. A request missing a required `_meta` field is rejected with `INVALID_PARAMS`.

SEP-2575 records the accepted design; the current MCP specification is authoritative.